**Q: Exact model string for Claude Opus 4.5? I've seen a short one and a long one.**

Both are real. The short one, `claude-opus-4-5`, is the alias, and it's the ID to prefer. The long one, `claude-opus-4-5-20251101`, is the full dated ID. Copy either string exactly and don't build variants by hand, since an incorrect model ID causes an API error.

Claude Opus 4.5 is deprecated. It retires on Jan 22, 2027 on the Claude API, Claude Platform on AWS, Microsoft Foundry and Claude Models on Google Cloud (Anthropic managed), while Amazon Bedrock and Google-managed Google Cloud set their own schedules. The suggested replacement is Claude Opus 5.6, `claude-opus-5-6`.